**Q: My app needs Claude to read PDFs and images, and a colleague keeps mentioning prompt caching. Is there one place I can study all of that?**

Those three topics share a section. "Features of Claude", part of the Claude Academy course "Building with the Claude API", has lessons on extended thinking, image support, PDF support, citations, prompt caching, and code execution and the Files API. Prompt caching gets the most room, with three lessons: "Prompt caching", "Rules of prompt caching" and "Prompt caching in action". Code execution and the Files API are taught together in a single lesson. The section ends with a quiz on features of Claude.